Bucket location for Enterprise Frontier Safeguards (EFS, beta on Claude Platform) is decided before setup begins. The customer picks the cloud account and a supported region, on either Amazon S3 or Google Cloud Storage. Cost is one factor in the decision. Anthropic performs its reads and writes on the bucket from its own regions, and this can affect the network transfer charges that the cloud provider bills to the customer.